A developer writing a weekly digest for a solar installation company stores each reviewer's verdict on a Claude security setting as a yes-or-no flag. The flag cannot separate "missing, and we accept that" from "missing."

Attestations in claude.ai's Security posture page make that distinction. An attestation is a person's recorded statement about a control, meaning a recommended setting or practice. It takes one of three values:

- Completed (`completed`): the control is in place.
- Accepted risk (`accepted_risk`): the control is not in place, and the organization accepts the risk.
- Failed (`control_failed`): the control is not in place.

When storing attestations read through the Compliance API, the developer should keep all three values. The identifier for a Failed attestation is `control_failed`; `failed` is the identifier for a control's result.